**Loop discipline for thinking agents on the Claude API**

The tool loop of an agent that uses thinking (the reasoning that Claude returns in `thinking` content blocks) rests on three habits. First, it inspects each block's `type`, such as `thinking`, `tool_use` or `text`, before reading it. Second, it returns every response complete, thinking blocks included, as the assistant message. Third, it treats `messages` as a list that only grows. In the Python SDK, the second and third habits meet in one line:

```python
messages.append({"role": "assistant", "content": response.content})
```

The Claude API answers with a 400 error if the loop edits or rebuilds thinking blocks.